**Which event shows the "Project coordinator" toggle changing in a Claude org?**

Look for the settings update type `coordinated_projects_enabled`. It appears inside the `updates` array of a `ClaudeOrganizationSettingsUpdated` activity, which you retrieve from the Compliance API with `GET /v1/compliance/activities`. Note that the type string doesn't repeat the label's wording, so a search for "coordinator" won't match it.

The "Project coordinator" setting controls whether members may work in projects that Claude coordinates, meaning projects whose `is_coordinated` is true. An entry looks like this:

```json
{
  "type": "coordinated_projects_enabled",
  "current_value": false,
  "previous_value": true
}
```

Either value field can be omitted, and each holds a boolean or null when present.